**Q: srt rejected `2001:db8::1:443` when I put it in my allowlist. I just want that IPv6 address on port 443. What's wrong with it?**

The brackets are missing. In `network.allowedDomains`, Anthropic Sandbox Runtime (srt) requires IPv6 literals to be bracketed, RFC 3986-style. The entry for that address and port is `[2001:db8::1]:443`, and an address with no port is written like `[::1]`.

An unbracketed entry containing several colons is rejected as ambiguous. The string `2001:db8::1:443` is itself a valid IPv6 address, so the final `:443` could be part of the address or could be a port suffix.